**Self-check exercises: the `span.outcome_evaluation_end` event in Claude Managed Agents**

In Claude Managed Agents (beta), an outcome is a task that a separate grader scores against a rubric. Each verdict arrives as a `span.outcome_evaluation_end` event. Try each exercise before reading its answer.

**1. List every value that `result` can take, and say why the field matters.**
There are five: `satisfied`, `needs_revision`, `max_iterations_reached`, `failed` and `interrupted`. The value determines what happens next in the session.

**2. Which value sends the agent around the loop again?**
`needs_revision` does. The agent starts another iteration after it.

**3. An end event shows `"outcome_evaluation_start_id": ""`. Is the payload corrupt?**
It is valid. The field usually holds an event ID like `sevt_01def...`, but it is empty when a `user.interrupt` reached an active outcome before evaluation had started. The `result` in that event is `interrupted`. Test for the empty string before using the field as a lookup key.

**4. Which identifier would let you group that event with others from the same outcome?**
Use `outcome_id` (for example `outc_01a...`), which is present on `span.outcome_evaluation_start`, `span.outcome_evaluation_ongoing` and `span.outcome_evaluation_end` alike.

**5. A client sends `user.interrupt` to a session that is paused at its session budget. What verdict should it wait for?**
It should not wait for one. In that state the interrupt is accepted and ignored, and the outcome remains active.

**6. An event reports the object below. Name what is missing.**

```json
"usage": { "input_tokens": 2400, "output_tokens": 350, "cache_read_input_tokens": 1800 }
```

The absent field is `cache_creation_input_tokens`, the fourth token count in the end event's `usage` object.